**Letting a mod decline a prompt suggestion**

A Claude Code mod that wants to turn down a prompt suggestion before it is generated gained that opportunity on December 15, 2026, in version 2.1.348. The event began firing at that earlier point in addition to its existing uses, so a mod meant only for toasts needed to match `place: "toast"` to avoid hearing the rest. The event in question is `ui.offer`.